# How to draft redlines the `/review-contract` way

Step 6 (Generate Redline Suggestions) of the `/review-contract` skill, found in the Legal plugin of Anthropic's knowledge-work-plugins repository, tells Claude how to propose contract edits, known as redlines. It applies to every deviation from the organization's negotiation playbook that was flagged YELLOW (Negotiate) or RED (Escalate).

1. **Quote the contract.** Begin with the current language of the relevant text.
2. **Write the replacement.** Supply exact alternative wording that is ready to insert, not vague guidance.
3. **Check the balance.** Hold firm on critical points while staying commercially reasonable. The skill warns that overly aggressive redlines slow negotiations.
4. **Give the reason.** Add a brief, professional rationale that is suitable for sharing with the counterparty's counsel.
5. **Prepare a second position.** For YELLOW items, include a fallback in case the primary ask is rejected.
6. **Rank it.** Indicate whether the redline is a must-have or a nice-to-have, since redlines are not all equal.
7. **Fit the relationship.** Adjust tone and approach according to whether the other side is a new vendor, a strategic partner or a commodity supplier.

Each finished redline is presented in six fields. **Clause** gives the section reference and clause name, and **Current language** holds an exact quote from the contract. **Proposed redline** carries the specific alternative text. **Rationale** runs 1-2 sentences and must be suitable for external sharing. **Priority** takes one of three values: Must-have, Should-have or Nice-to-have. **Fallback** states the alternative position if the primary redline is rejected.

Redlines produced this way assist a legal workflow and are not legal advice. Qualified legal professionals should review them before they are relied upon.